**Example content: the first step before building moderation with Claude**

Example content is the starting point for a content moderation solution built with Claude. Before development begins, create examples of content that should be flagged and examples of content that should not. Include edge cases and challenging scenarios that a moderation system might find difficult to handle effectively. Afterward, review the examples to produce a well-defined list of moderation categories.